Forty landscaping firms draft quotes in one web tool, and the tool calls Claude for each of them. The developer keeps a home-made table to guess which firm caused which request.

Those firms are end customers: they use Claude through his product. The `claude-api` skill, an Agent Skill bundled with Claude Code, has two subcommands for end customers:

```text
/claude-api user-profiles
/claude-api customer-zdr-eligibility
```

The first fits his problem, because it changes code to create user profiles and attribute requests. It belongs to the skill as bundled with the latest version of Claude Code.

The second writes code that checks which end customers are eligible for zero data retention (ZDR). It also needs the latest Claude Code version, and it has further limits: it isn't available when telemetry is off, or when Claude Code runs through a cloud platform or a Claude apps gateway.